**Status prints as "ended" but my comparison is false**

*Confused. With the Claude API in Ruby, `puts` shows my Message Batch status as ended, yet `processing_status == "ended"` evaluates to false. What am I missing?*

You're comparing a Symbol with a String. The Claude Ruby SDK returns a batch's `processing_status` as a Symbol, so the finished value is `:ended`, and a test against the String `"ended"` never matches. A polling loop built on that test keeps waiting after the batch is done. Change the right-hand side:

```ruby
sleep 60 until client.messages.batches.retrieve(batch.id).processing_status == :ended
```

The same rule covers result types when you read the output. Match `result.type` against `:succeeded`, `:errored`, `:canceled` and `:expired`, not against quoted strings.